**Remove Federation Rule Workspace (Claude API)**

Remove Federation Rule Workspace is an organization endpoint of the Claude API that disables a workload identity federation rule for one workspace. The request uses the DELETE method, and its path names both the rule and the workspace:

```
DELETE /v1/organizations/federation_rules/{federation_rule_id}/workspaces/{workspace_id}
```

Callers authenticate with an OAuth access token that carries the `org:admin` scope, since Admin API keys are not accepted here.